**Filling a four-column lead table from inbound emails with Claude**

A sales table with columns for name, address, plan and demo interest needs the same four keys from every email. Given a note in which John Smith asks about the Enterprise plan and a demo next Tuesday at 2pm, plus a prompt to extract the key information, Claude Opus 5.6 returned this record:

```json
{"name":"John Smith","email":"john@example.com","plan_interest":"Enterprise","demo_requested":true}
```

The shape came from an object schema that declares three strings and one boolean, lists all of them as required and sets `additionalProperties` to `false`. The Claude API feature that applies such a schema is structured outputs, configured in `output_config.format`.